**Q: I've reviewed plenty of sensitivity grids with arbitrary ranges. What rule does Anthropic's dcf-model skill use to pick the axis values?**

The dcf-model skill in the anthropics/financial-services repository builds each axis symmetrically around the model's base case:

```
axis_values = [base - 2*step, base - step, base, base + step, base + 2*step]
```

Five values is an odd count, which guarantees a center cell. In the skill's illustration, base WACC is 9.0% and base terminal growth is 3.0%, with 0.5-point steps. The WACC rows run 8.0%, 8.5%, 9.0%, 9.5% and 10.0%, and the terminal growth columns run 2.0%, 2.5%, 3.0%, 3.5% and 4.0%. The middle row holds the base WACC and the middle column holds the base terminal growth.